**Q: Is there a shorter way to get the JSON or loop over chunks of a raw Claude API response in Python? Going through `.http_response` every time feels clunky, and we just moved to `anthropic` 1.x.**

There is. In the `anthropic` Python SDK 1.x, `.with_raw_response` returns `APIResponse` (sync) or `AsyncAPIResponse` (async), and both classes expose `json()` plus the `iter_bytes()`, `iter_text()` and `iter_lines()` iterators directly.

```python
# sync client
data = r.json()

# async client
data = await r.json()

# async client, reading chunks instead
async for chunk in r.iter_bytes():
    ...
```

In 0.x these were reachable only through `r.http_response`, as in `r.http_response.json()`. That route still works in 1.x, so existing code that uses it does not have to be rewritten.